**Q: What kinds of cases are in the sample transactions for the MongoDB Atlas fraud-review cookbook, and why that mix?**

The 20 sample transactions in `seed_transactions.jsonl`, read by the Claude Managed Agents notebook `CMA_with_mongodb_atlas.ipynb` in Anthropic's claude-cookbooks repository, fall into five lanes, or categories of case: clean approve, clear reject, structuring, high value and fraud ring. The mix is chosen so that hybrid retrieval and the graph traversal, two of the retrieval patterns the cookbook covers, each have something genuine to surface. The file also includes borderline cases, which the fraud-review agent should escalate rather than auto-decide.